**Fewer arithmetic slips for very few extra tokens**

Consider a form that takes a single figure from Claude Opus 5.6 and displays it with no explanation. If the request runs at `low` or `medium` effort, the figure is now and then wrong because the model skipped steps. Errors fell significantly in Anthropic's testing, at the price of very few additional output tokens, once the model was told to do the calculation step by step first, either in its thinking or with a tool. That instruction, Anthropic's sample calculation text, goes in the system prompt.